**Letting Claude use a connector tool in Slack with no question**

Some tools on your own claude.ai account, such as one from a calendar connector, may be ones you want Claude to use freely during your Slack channel tasks. In Claude Tag, once you've approved a task that draws on these personal connectors, Claude runs such a tool in the thread without checking with you if you gave it the right permission. You set that permission yourself under **Tool permissions**, and its name is **Always allow**.